Linked billing, a beta part of Claude Platform OAuth, lets a customer's Claude organization approve an app and pay for that app's Claude API usage at the organization's own rates. Building it involves two jobs: linking the customer and billing requests to them. Anthropic's guide "Link and bill a customer" covers both jobs and has the developer start with a test customer. Requests that send `billing_policy` need the beta header `user-profiles-billing-2026-10-01`, and other requests don't. Because Claude Platform OAuth is prerelease software, its endpoints, parameters and behavior can change during the beta, and it might not be suitable for production use.